An app that creates, reads, removes or lists email filters in Zoom Mail calls four endpoints, each tied to a different granular OAuth scope. The Zoom plugin's granular scopes reference, part of Anthropic's knowledge-work-plugins repository, gives the mapping: listing filters takes `email:read:list_setting_filters`, getting one filter takes `email:read:setting_filter`, creating a filter takes `email:write:setting_filter`, and deleting one takes `email:delete:setting_filter`. For every one of these endpoints the reference also names an `:admin` variant, for instance `email:write:setting_filter:admin`.